`mcpResourceToContent` and `mcpResourceToFile` are beta helpers in the Anthropic TypeScript SDK, imported from `@anthropic-ai/sdk/helpers/beta/mcp`. Each takes a Model Context Protocol (MCP) resource read by a connected MCP client with `readResource`. The first makes it an entry for a message's `content` array, and the second makes it a value for `anthropic.files.upload`.

```typescript
const resource = await mcpClient.readResource({ uri: "file:///path/to/doc.txt" });
await anthropic.beta.messages.create({
  model: "claude-opus-5-6",
  max_tokens: 1024,
  messages: [
    {
      role: "user",
      content: [mcpResourceToContent(resource), { type: "text", text: "Summarize this document" }]
    }
  ]
});

const fileResource = await mcpClient.readResource({ uri: "file:///path/to/data.json" });
await anthropic.files.upload({ file: mcpResourceToFile(fileResource) });
```